**Where the tunnel ID, domain and image digests go**

After an Owner hands over a Claude Enterprise MCP tunnel's ID and domain, and you have verified the release's digests, those values need a home that Docker Compose reads. An ID such as `tnl_01...` goes in `TUNNEL_ID`, and a domain such as `abc123.tunnel.anthropic.com` goes in `TUNNEL_DOMAIN`. The address `us-docker.pkg.dev/anthropic-public-registry/images/tunnel-gateway@<gateway-digest>` becomes `PROXY_IMAGE`, while `us-docker.pkg.dev/anthropic-public-registry/images/tunnel-client@<client-digest>` becomes `TUNNEL_CLIENT_IMAGE`. Private registry copies take the place of those two addresses if you made any, and a further install of an existing tunnel repeats its ID and domain. All four lines live in the deployment's `.env` file.